Adspirer Retail Media Ads, the Claude marketplace plugin for Amazon Ads and Walmart Connect, provides analytics across eight advertising metrics: ACoS, TACoS, ROAS, CPC, CTR, conversion rate, impression share and spend. It also offers wasted-spend audits and search-term reporting, which its listing says are there "so you know where every dollar went." Placement-level reporting shows where the advertiser is winning and losing impression share.